**I need test fixtures for a Compliance API Security posture reconciler. Isn't `failed_check_accepted_risk` a mismatch, given that it says "failed"?**

Not when it pairs with the stored activity. Take `directory_sync_enabled`: your SIEM holds an `attested` activity with `accepted_risk`, created at `2026-10-20T15:04:00.220114Z`. The Security posture endpoint returns `failed_check_accepted_risk`, `state` `in_force`, and an `attested_at` at that same time. The status pairs with `accepted_risk`, so this is decision-table row 1, a Match, with nothing to do. A second fixture is `allowed_invite_domains`, with nothing stored and a response of `descriptive` with `attestation` `null`. It is never compared: set-aside rule S4 skips entries whose `status` is `descriptive`, `not_applicable`, or `not_evaluated`.